`RotateWebhookSecret` is one of six webhook IAM actions on Claude Platform on AWS, and it authorizes `POST /v1/webhooks/{id}/regenerate_signing_secret`. The other five cover the webhook itself:

| Action | Route |
| --- | --- |
| `ListWebhooks` | `GET /v1/webhooks` |
| `GetWebhook` | `GET /v1/webhooks/{id}` |
| `CreateWebhook` | `POST /v1/webhooks` |
| `UpdateWebhook` | `POST /v1/webhooks/{id}` |
| `DeleteWebhook` | `DELETE /v1/webhooks/{id}` |

These Claude Managed Agents actions use the `aws-external-anthropic` prefix, and CloudTrail logs all six routes as Management events.